A school-timetabling agent has long shown its written summaries live by sending the `fine-grained-tool-streaming-2025-05-14` beta header. Now the developer wants the agent to operate an old desktop scheduling program, adds a computer use toolset entry, and the Claude API rejects the request.

The header and the toolset entry conflict. A request cannot combine that header with a computer use or browser use toolset entry. The fix has two steps. Remove the header, then set `eager_input_streaming` to `true` on each user-defined tool whose input should arrive unbuffered, such as `write_timetable_summary`, keeping streaming enabled on the request.

This per-tool field replaces the header as the way to turn on fine-grained tool streaming, the feature that sends tool input as Claude generates it. Once the header is gone, tools that leave the field unset use standard buffered streaming.